**Destination selector for permission requests (Claude Code 2.1.3, VS Code)**

The destination selector is a clickable control that the VS Code extension of Claude Code added to permission requests in version 2.1.3. It lets the user choose where the settings are saved. Four destinations are offered: this project, all projects, shared with team, or session only.